**I expected variants like `CallError::RateLimit` in the Claude API Rust SDK. How is status handling done without them?**

Every error response arrives as `CallError::Api(error)`, and you narrow it with match guards, from most specific to least:

```rust
match call_error {
    CallError::Api(error) if error.error_code() == Some(&ErrorCode::EnforcedSpendLimitReached) => { /* one error code */ }
    CallError::Api(error) if error.kind() == ApiErrorKind::RateLimit => { /* 429 */ }
    CallError::Api(error) if error.is_client_error() => { /* every 4xx */ }
    CallError::Api(error) if error.is_server_error() => { /* every 5xx */ }
    CallError::Api(error) => { /* remaining error responses */ }
    _ => { /* timeouts, connection failures */ }
}
```

`error_code()` picks out one specific cause, here the monthly spend cap. `kind()` picks out one HTTP status. When a status has no `ApiErrorKind` variant, compare `error.status()` in the guard. The order is significant, because the first matching arm wins.